One Python SDK call can serve both kinds of refusal, those that come with a retry token and those that don't. The expression below sends the token when it exists and leaves the parameter out of the Claude Messages API request otherwise:

```python
fallback_credit_token=token or anthropic.omit,
```

The tokenless path has a cost risk, because server tools can execute and be charged again on that retry. This guard is needed since fallback credit, the `fallback-credit-2026-07-01` beta that discounts retries on another model, doesn't attach a token to every refusal.